**One question for the inference provider before enabling system events**

Does the inference provider accept a message with the `system` role on this model? An operator of a self-hosted Claude Managed Agents server needs a confirmed yes before letting the model's sessions take `system.message` events. A wrong guess is lasting: once a session has received such an event and the provider refuses it, all of that session's later turns fail, even after the option is switched off. The option is the `system_message_supported` field in `models.settings`.